A newsroom tool lets editors launch a fact-checking assistant with optional tweaks. The code fills every unused option with `None`, and launches now fail with a 400 error, `agent_model_required`, whenever the editor leaves the model dropdown empty.

The launch uses `agent_with_overrides` in Claude Managed Agents, the form of the `agent` parameter that changes an agent's configuration for one session. In that form `null` means "clear this field", and `model` can never be cleared. Sending `model: null` returns the 400 `agent_model_required`.

To keep the agent's own model, the key must be left out, because an omitted field is inherited from the referenced agent version. In Python:

```python
agent_param = {"type": "agent_with_overrides", "id": agent.id}
if chosen_model:
    agent_param["model"] = chosen_model

session = client.beta.sessions.create(
    agent=agent_param,
    environment_id=environment_id,
)
```

The same habit affects other fields: `"system": None` is accepted and clears the system prompt.